In Workload Identity Federation, which trades an identity provider's signed JWT for a short-lived Claude API access token, the reason code `jti_reused` marks a rejected replay. By default, a JWT that includes a `jti` claim is good for exactly one exchange, so a second attempt with that JWT fails under this code. The usual source is a retry loop that resends a cached JWT. A workload that requests tokens from its identity provider directly should mint a fresh JWT for each exchange.